`get_final_message()` is the method on an Anthropic Python SDK stream that returns the complete Message from the Claude Messages API with no event handling in your code. The example below requests up to 128000 tokens from `claude-opus-5-6`, a case where the SDK requires streaming for large `max_tokens` values, and afterwards prints only the text blocks.

```python
client = anthropic.Anthropic()

with client.messages.stream(
    max_tokens=128000,
    messages=[{"role": "user", "content": "Write a detailed analysis..."}],
    model="claude-opus-5-6",
) as stream:
    message = stream.get_final_message()

for block in message.content:
    if block.type == "text":
        print(block.text)
```